**Who actually runs the function**

A clinic's booking assistant, written by a freelancer named Hana, never checks the calendar. She described a scheduling function to Claude through the Claude API and assumed that Claude would run it for her. In this tool use workflow, execution is the client's job.

The Claude Cookbook's Retrieval Augmented Generation guide (July 2, 2024) lists what follows a response whose `stop_reason` is "tool_use", the signal that Claude has decided to use a tool:

1. Extract the tool name and input from Claude's request.
2. Execute the tool code on the client side.
3. Send Claude a new message containing a `tool_result` content block.

For Hana, that means reading which function Claude named and with what input, querying the calendar from her own code, and returning the open slots inside a `tool_result` block in her next message.